Before his committee signs off on replacing a warehouse scheduling application, an operations director asks what decisions are still waiting on people rather than on engineers. The code-modernization plugin for Claude Code collects them in one place. Its `/code-modernization:modernize-brief` command writes a plan called the Modernization Brief (`MODERNIZATION_BRIEF.md`), and section 7, Open Questions, lists everything needing a human decision before Phase 1. Each item is a checkbox, and the approver ticks it.

One kind of entry comes from earlier rule reviews. If `RULE_REVIEWS.json` or `RULE_REVIEWS.md` exists, a business rule that a reviewer marked `wrong` or `discuss` is listed in section 7 with the reviewer's note, and the phase covering its module is blocked on it. The director reads section 7 and ticks the boxes in the file.